Amara leads a two-person engineering team at an online tutoring startup. Their phone integration has to keep working while old and new field names are both in circulation, and they are also about to build a new call summary feature. She wonders how to handle the overlap and which names the new work should use.

The compatibility strategy in the Zoom Phone migration notes of the Zoom plugin, a partner-built Claude plugin in the anthropics/knowledge-work-plugins repository, gives two recommendations. The first reads "Add adapters for old/new field names during transition windows." An adapter here is code that handles both versions of a field name. The second reads "Prefer v3 naming for all new features and schemas."

Amara applies them separately: the existing integration gets adapters for the transition window, and the call summary feature and its schema start on v3 naming.